**Migration note: reusing a Messages API stream accumulator with Claude Managed Agents**

An accumulator is the code that joins streamed fragments into running text. One written for Messages API streaming does not carry over unchanged to Managed Agents live previews, the opt-in events that show assistant text during generation. The wire format differs: the delta type is `content_delta`, not `content_block_delta`.

A preview opens with an `event_start` that announces the `type` and `id` of the upcoming event. For an `agent.message`, `event_delta` events with incremental text come next:

```json
{"type": "event_start", "event": {"type": "agent.message", "id": "sevt_01abc..."}}
{"type": "event_delta", "event_id": "sevt_01abc...", "delta": {"type": "content_delta", "index": 0, "content": {"type": "text", "text": "Here is the summary"}}}
```

The ported code follows the accumulate-and-reconcile pattern, which treats the preview as a scratch buffer keyed by `(event_id, index)`:

1. When `event_start` arrives, make an empty entry for the announced `id`.
2. For every `event_delta`, append `delta.content.text` under `(event_id, delta.index)` and show the text gathered so far.
3. Once the buffered `agent.message` (the finished event) arrives, find the preview with the same `id`, throw the accumulated text away and render the message's own content.

The third step matters because previews are best effort. The server may shed deltas under load, so the accumulated text can be only a prefix of the real message.

Check the SDK language before porting anything. The Python, TypeScript and Go SDKs already include an accumulator helper that implements this pattern, so projects in those languages can use the helper instead of adapting old code. In any other SDK, the three steps are written by hand against the generated event types.